Three levels appear in a trace that connects application code to the Claude API: your span on the outside, the Anthropic SDK's span within it, and the API span innermost. Where the call is placed is what links them. If your service has an OpenTelemetry span for an operation such as handling a support ticket, make the Anthropic TypeScript SDK call while that span is active. Calling the SDK from inside your own span is the method for connecting Claude API spans to your traces.